**Fetching a Managed Agents session from a shell**

To inspect a Managed Agents session from the command line, set `SESSION_ID` to the session's ID and `ANTHROPIC_API_KEY` to a Claude API key, then run:

```bash
curl https://api.anthropic.com/v1/sessions/$SESSION_ID \
    -H 'anthropic-version: 2026-10-21' \
    -H 'anthropic-beta: managed-agents-2026-04-01' \
    -H "Authorization: Bearer $ANTHROPIC_API_KEY"
```

The command sends version `2026-10-21`, beta `managed-agents-2026-04-01` and Bearer authentication. The operation it invokes is the Claude API's Get Session endpoint, `GET /v1/sessions/{session_id}`, which is in beta.